To avoid making product counsel re-type what is already written down, the setup interview of Anthropic's product-legal plugin offers a shortcut ahead of its structured review-process questions. The user can paste or give a file path to a framework, a calibration table or earlier launch memos, and Claude is instructed to pull out the review categories, the line between P0 blockers and FYIs, and the house format, then confirm them and skip the matching questions. Users with nothing to share answer question by question. This step begins Part 2 of `cold-start-interview` in the claude-for-legal repository.